Controlling what a Claude Opus 5.6 request costs, and how much the model thinks, is mainly the job of the effort parameter, since adaptive thinking is always on for this model. The recommended routine begins with `output_config={"effort": "medium"}` in the Python SDK's Messages API call, stating the default explicitly. Testing on real tasks then shows whether `low` preserves quality or whether `high`, `xhigh` or `max` improves results enough to be worth paying for.